`experimental-claude-tag-2026-10-21` is the `anthropic-beta` value used in the example call to Get Bundle Plugins, the beta Claude API endpoint that returns the Plugin identifiers of a Claude Tag Bundle. That call pairs it with `anthropic-version: 2026-10-21` and supplies the API key as a bearer token in the `Authorization` header:

```bash
-H 'anthropic-version: 2026-10-21' \
-H 'anthropic-beta: experimental-claude-tag-2026-10-21' \
-H "Authorization: Bearer $ANTHROPIC_API_KEY"
```